When the draft proof of a math-proof siege run goes out for checking alongside the commit wave, its whole text is transferred with the shell: the judge sub-agent uses `cat` on `DIR/proof.md` in the run directory and does not retype the argument. The copy lands in a single verify query, and only one is written. That file is `DIR/r3_verify.md`, required by the SELECT BRIEF of the `/math-proof:siege` skill in the math-proof plugin for Claude Code.